**How a self-hosted Claude Managed Agents server obtains short-lived gateway tokens**

A self-hosted Claude Managed Agents server can send its model calls through a model gateway that you run. Some gateways refuse long-lived keys and accept only access tokens that expire quickly. For those, the server has a credential supplier, meaning a method of obtaining the gateway credential, called `oauth_exchange`. You select it in the server's YAML settings file, in the `credentials` block of a gateway configuration:

```yaml
inference:
  credentials:
    supplier: oauth_exchange
    assertion:
      url: "https://app.example.com/assertion"
      auth: { type: mtls, cert_file: /etc/callback/client.pem, key_file: /etc/callback/client.key }
    exchange:
      token_url: "https://login.example.com/oauth2/token"
      grant_type: "urn:ietf:params:oauth:grant-type:jwt-bearer"
```

The two sub-blocks mirror the two steps behind every token. In the first step, the server calls the address in `assertion.url`. This is an HTTP callback that you write yourself, and its job is to return an assertion: a signed statement, usually a JSON Web Token (JWT). In the second step, the server trades that assertion at your OAuth token endpoint, `exchange.token_url`, for an access token. The access token is what travels to the gateway.

The server has to prove its identity to the callback, and `assertion.auth` says how. Above, `type: mtls` presents a client certificate named by `cert_file` and `key_file`. The alternative is a bearer token that the server reads from a file, written `auth: { type: bearer_file, token_file: /etc/callback/token }`.

The exchange request is minimal unless you extend it, carrying `grant_type` and the assertion and nothing else. An endpoint that demands more can be satisfied by adding `client_id`, `scope`, `params`, or `auth` under `exchange`. When even those four fall short, drop `exchange` entirely. The callback then obtains the access token on its own and places it in the `assertion` field of its reply, and the server sends that value to the gateway.